"It keeps its reasoning now, but are the answers still good?" asks the lead on a board-game rules assistant that has no quality tests. The developer has replaced rolling truncation with a single summary message, so that Claude Sonnet 5.5 on the Claude API stops rejecting replayed `thinking` blocks. Preserved thinking rejects them when the `system` prompt, `tools` or earlier messages have changed.

A fix like this affects behavior, so it needs an eval, and a minimal one has three parts. The first is a frozen set of 20-30 real conversations taken from captured traffic. The second is whichever per-conversation judgment is cheapest for the workload: golden outputs to diff against, a short rubric, or an automated checker. The third is a runner that replays one configuration and reports the pass rate beside the break share, meaning the share of conversations that break. Quality and kept reasoning then appear together for each configuration.